`find_one_by.roles`, the role filter of the `anthropic_organization_user` data source in the Anthropic Terraform provider, accepts different values depending on the organization type. Console and API organizations accept `user`, `developer`, `billing`, `admin` and `claude_code_user`. Claude Enterprise organizations accept `user`, `owner`, `primary_owner`, `membership_admin` and `managed`. The example uses values valid for a Console or API organization.

```hcl
find_one_by = {
  roles = ["developer", "claude_code_user"]
}
```